An engineering tools team lets colleagues close bugs through an AI assistant. Closing a bug can demand extra fields, and each answer may demand another. Marcus, who maintains the integration, has sketched a database table just to remember half-finished answers between questions.

Model Context Protocol SEP-2322 (Multi Round-Trip Requests, Final, created 2026-02-03) shows how to drop that table. Its worked example is an Azure DevOps tool, `update_work_item`, that moves a Bug to "Resolved". Custom rules require specific fields on certain state transitions, so the server gathers them through iterative elicitation, meaning repeated requests for user input. Context gathered so far goes into `requestState`, a string that the server sends to the client and the client echoes back uninterpreted on its next retry. The final update then runs without any server-side storage.

This mechanism replaces the earlier way of sending server-initiated requests and is a breaking change. The current MCP specification holds the authoritative requirements.